File expiry in the Claude Files API sets a time at which an uploaded file expires, but it isn't a guaranteed-deletion control. In the Anthropic C# SDK the setting is `ExpiresInSeconds` on `FileUploadParams`. Before relying on it for data handling, read the File expiration material in Anthropic's Files API documentation, and don't assume that an expired file is guaranteed to be deleted.